When a change is large or carries more risk than usual, it helps to know which files are involved while the code is still untouched. Claude Code can show you that file list ahead of time, before any edit is made. The feature that does this is plan mode, and larger or riskier changes are the case to use it for.